**Q: I'm on the free plan of Ample Computer and figured my app could send email from its own address straight away. Is that so?**

Not on the free plan. The listing for Ample Computer, the hosting plugin in the Claude marketplace, marks email as a feature for paid plans. On a paid plan, Claude can send email from your app's own address, such as `hello@yourapp.ample.run`.

These are the plugin's seven email tools:

- `ample_email_disable`
- `ample_email_enable`
- `ample_email_get`
- `ample_email_preview`
- `ample_email_send`
- `ample_email_status`
- `ample_email_template`

New Ample Computer accounts start on the free plan, so a new user needs a paid plan before sending mail from the app's address.